**System-wide proxy routing and its HTTPS limit**

Claude Code and the Agent SDK can send HTTP traffic through a proxy system-wide, rather than redirecting only sampling API requests. Be aware of what the proxy can do with HTTPS in this mode: the traffic passes through an encrypted CONNECT tunnel, and its contents stay unreadable and unmodifiable to the proxy unless TLS interception is in place. The two environment variables that turn on this routing are `HTTP_PROXY` and `HTTPS_PROXY`:

```bash
export HTTP_PROXY="http://localhost:8080"
export HTTPS_PROXY="http://localhost:8080"
```